Hold on to the most recent installer you fetched, because the download URL won't hand you an older one when the newest is missing. Shortly after a new version number shows up in the redirect's `Location` header, the matching offline installer for Claude Desktop on third-party (3P) may not be available yet, and trying again later is the remedy. A Linux version may lack an offline installer altogether, in which case downloads resume with the following version. In both situations the failed download returns HTTP 404.